**Can an in-house team get Spellbook to review contracts our way every time?**

Yes, through a Spellbook feature called Playbooks, which turns a team's review practice into enforced policy. An in-house legal team codifies how it reviews master service agreements and NDAs, including what it negotiates and what it concedes. Spellbook's Claude-powered agents then apply that standard to every contract that follows. Anthropic's case study on Spellbook lists this among the results: each legal team's own review standards applied automatically, at a volume of thousands of contracts a year.